**Q: What can the Claude Code app write to on our GitHub Enterprise Server, and why does it need each one?**

The GitHub App manifest for Claude Code on GitHub Enterprise Server (Team and Enterprise plans) sets read and write access for five permissions:

- **Contents** lets Claude clone repositories and push branches.
- **Pull requests** covers creating PRs and posting review comments.
- **Issues** is used to respond to issue mentions.
- **Checks** allows Code Review to post its check runs.
- **Repository hooks** is used to create a webhook on a plugin marketplace repository. That happens when **Sync automatically** is turned on for that marketplace, on the **Marketplaces** tab or page in claude.ai's **Organization settings**.

The remaining permissions in the manifest are read access only.